**Can I give contractors a weekly budget in Claude Enterprise instead of a monthly one?**

*I'd like their allowance to refill every Monday through the Spend Limits API.*

Not with the periods available. In the Claude Enterprise Spend Limits API, `period` is the recurring window over which a limit is enforced and after which spend resets, and `monthly` is the only supported value. The counter resets at 00:00 UTC on the first of each calendar month, so January spend stops counting the moment February 1 begins in UTC.

A limit is identified by its `(scope, period)` pair, for example one user plus `monthly`. Even with a single value today, treat `period` as an open set: write your parser so that an unfamiliar period string doesn't crash it.